**The anatomy of one email in the email-sequence skill**

The `email-sequence` skill, part of the Marketing plugin in Anthropic's knowledge-work-plugins repository, treats each email in a sequence as a unit with seven parts. They are the subject line, the preview text, a one-sentence purpose, the body copy, the primary CTA (call to action), the timing, and the segment/condition notes. The purpose sentence records why the email exists and what it moves the recipient toward.

For subject lines, the skill asks Claude for 2-3 options per email, written from different angles: curiosity, benefit-driven, urgency, personalization or question-based. Each should stay under 50 characters where possible, and the draft should note preview behavior on mobile. Preview text has its own range of 40-90 characters. It is meant to complement the subject line rather than repeat it, adding context or intrigue that makes an open more likely.

Body copy is delivered as a full draft, ready to use. It follows a clear hierarchy of hook, body and CTA, and its paragraphs run to 2-3 sentences at most. Formatting should be scannable, with key phrases in bold where appropriate. Personalization tokens, which stand in for recipient details such as first name, company name or product used, appear where they are relevant.

The body leads to one primary CTA per email, specified as the button text together with its destination. A secondary CTA is included only if it is appropriate for the stage that the sequence has reached.